**Q: We queue incoming user messages until the current `wait` finishes, so that the agent isn't disturbed. Is that the intended design?**

**A:** No. With async tools on the Claude Messages API, a user message that arrives while you hold a `wait` call (leave it unanswered) ends the hold. Answer the call, and put the user's text last in the same message, after any late results. If an async call stays running, Anthropic recommends ending the answer's `content` with a space and then this text:

```text
If a message from the user follows that you have not answered and it needs a tool call, make that call now. Otherwise write your reply in a response with no call, even if you can only say that the work is still running. Do not call wait in that response.
```